The error `model is not supported` means that a self-hosted Claude Managed Agents server running with `inference.provider` set to `anthropic` or `bedrock` hasn't found the model an agent names. It appears when you save the agent. Check two causes. The server may be unable to read the provider's model list, or Amazon Bedrock may list the model under another ID, which calls for mapping the model ID.